**Verifying web search answers from Claude**

Web search in the Claude apps returns responses with citations, on supported models such as Opus 5.5, Haiku 5.5 and Fable 5.1. Claude strives for accuracy, yet important information should still be verified by the user. Two habits are recommended. The first is to cross-reference the cited sources in order to understand the full picture. The second is to rely on authoritative sources whenever a decision is critical.